**When the QuickDesign skill chooses `--reference-audio`**

`--reference-audio`, the QuickDesign CLI flag that gives Seedance 2.0 R2V a voice to match, is what the QuickDesign skill tells Claude to think of, rather than text-to-speech (TTS), when a user says "voice continuity", "same voice" or "use this audio as reference". The skill keeps TTS, voice cloning and lipsync for a different case, where the user explicitly wants a scripted voice, such as dubbing a custom voice over Seedance video. That chain is not meant for character voice continuity.